**Creating resources under several identities with the Anthropic Terraform provider**

Three identities in one Terraform configuration is the case that one of Anthropic's Claude Managed Agents examples demonstrates. The technique it uses is aliased provider blocks, and the result is a set of resources created under those three identities. To study or copy the configuration, look in the repository anthropics/terraform-provider-anthropic for the Managed Agents example called `multiple-identities`.